**I'm an admin on an Enterprise org and we've connected Claude Tag. How do I find where its default models are managed?**

Start from the Models admin page. The Claude Code 2.1.319 release (November 6, 2026) added a Claude Tag row to that page, and the row links to the place where Claude Tag's model defaults are managed. Follow the link to reach them.

The row was added for Enterprise organizations that have Claude Tag connected, and both conditions apply. If you don't see a Claude Tag row on the Models admin page, confirm that the organization is on Enterprise and that Claude Tag is connected to it.